The developer of a recipe-costing plugin for a restaurant group is puzzled. The check on her upload finished, but it neither approved nor rejected the version, and she cannot serve it to the kitchen managers.

She is looking at a `content_scan` that is `completed` with `unknown`, as reported by the Plugins API on Claude Platform. Since only `pass` and `warn` let a version through, `unknown` blocks it.

The first step is to store a new version of the plugin and read that version's scan. For an organization-owned plugin in a `manual` marketplace, storing a version means uploading it; if the plugin is not pinned, members can lose it after the upload. If the new version also reads `unknown` and she has nothing to change in the files, the next step is to contact support.